A game studio's build assistant sometimes asks to wait for a level build and to read a log file in the same response. The first version of the loop then paused for ten minutes before returning the log.

With async tools on the Claude Messages API, Claude calls the `wait` tool and the application holds that call by leaving it unanswered. The loop should hold only when the response calls nothing but `wait`. The hold lasts at most the minimum of the application's maximum wait and any integer `timeout_seconds` in the wait calls' input. In Python, where `calls` are the response's `tool_use` blocks:

```python
MAX_WAIT_SECONDS = 600
limit = 0
if all(call.name == "wait" for call in calls):
    timeouts = [call.input.get("timeout_seconds") for call in calls]
    limit = min([MAX_WAIT_SECONDS, *(t for t in timeouts if isinstance(t, int))])
```

When other tools are called too, the limit stays 0, and the loop only collects the calls that have already finished.